**Q: Quick check before we add it: the Chargebee plugin for Claude has separate tools for listing invoices by customer and by subscription, correct?**

Correct. Both appear among the four invoice lookup tools in the Chargebee plugin's Claude marketplace listing:

- `invoice_lookup-retrieve_invoice_tool`
- `invoice_lookup-list_invoices_by_customer_tool`
- `invoice_lookup-list_invoices_tool`
- `invoice_lookup-list_invoices_by_subscription_tool`

Three of the four are list tools: one by customer, one by subscription and one with no qualifier in its name. The remaining tool is named for retrieving an invoice. Invoices are one of the four kinds of live Chargebee data that the plugin connects to Claude, along with subscriptions, customers and payments.